**`filter[]` on Get Plugin Usage**

`filter[]` scopes the results of the Claude API endpoint `GET /v1/organizations/analytics/plugins`. Each entry has the form `dimension:value`, for example `filter[]=rbac_group_id:{id}`. Repeating the parameter within one dimension means OR, and across different dimensions it means AND. The supported dimensions are `plugin_name`, `product`, `rbac_group_id` and `user_id`; any other returns 400. A request can hold at most 100 entries.

```
GET /v1/organizations/analytics/plugins?date=2026-03-02&filter[]=rbac_group_id:{id}
```